Most of Bashir's robotics team runs Claude Code through Amazon Bedrock, and they were unaffected when the company deployed login rules. One engineer's session refuses to start, though her cloud credentials are fine. Months ago she tried a Claude Console login on the same laptop.

Under `forceLoginMethod` or `forceLoginOrgUUID`, a cloud provider session is blocked only while another credential is still on the machine: `ANTHROPIC_API_KEY`, `ANTHROPIC_AUTH_TOKEN`, an `apiKeyHelper` credential, or an API key saved by an earlier Console login. Once she removes the leftover key, the session starts. Such sessions authenticate against the cloud provider, whose access policies govern them.

Sessions using an Anthropic profile or federation credentials follow the same rule and are blocked only when one of those credentials is also present. The two keys don't check which organization a profile belongs to.